**Load balancer config question: it rebuilds headers from a fixed list, and `anthropic-beta` isn't on that list. Bodies go through untouched. Problem for Claude API traffic?**

Yes, for any caller who sets `thinking.block_binding`. That field depends on a beta, `thinking-binding-controls-2026-08-01`, which travels in the `anthropic-beta` header. Your setup removes the header and still forwards the setting, and the Claude API answers such a request with a 400 error.

Add `anthropic-beta` to the list and relay its value exactly as the caller sent it. Treat `thinking.block_binding` the same way. The rule holds for any proxy, gateway or library that sits between callers and the Claude API: the header and the field both pass through unchanged.